`resources/directory/read` in SEP-2640, the Model Context Protocol (MCP) Skills Extension (Final, created 2026-04-23), works only on directory resources, that is, resources whose `mimeType` is `inode/directory`. Two cases are errors: the URI does not exist, or it exists and is something other than a directory resource. In both, the server MUST respond with error `-32602` (Invalid params). `resources/read` reports unknown resources with that same code.